**Question from a teammate reviewing costs:** I inherited a service that calls `us.anthropic.claude-opus-4-6-v1` on Amazon Bedrock. Does that `us.` change what we pay, and why would anyone use it?

**Answer:** The `us.` prefix selects a regional endpoint, also labeled CRIS. Regional endpoints send traffic through specific geographic regions, and they're the required choice for data residency and compliance requirements. They cost more: on Claude 4.5 and later models outside AWS GovCloud, a regional endpoint carries a 10 percent pricing premium over a global endpoint. Claude Opus 4.6 falls within that model range. The alternative is a global endpoint (`global.` prefix), which has no premium, routes dynamically to regions with capacity, and works best where data residency is flexible.